"Sub-task Workflow", scenario 6 in Canopy's `BUILD_PLAN.md`, adds three sub-tasks to a sample story called "Implement checkout flow". It requires every sub-task to have its own issue key and requires the story to show a progress count: 0/3 at the start, 1/3 after the first is checked off, and 3/3 when all are complete. Finishing the sub-tasks must leave the parent story in its original status. The file specifies Canopy, a JIRA-like app, and sits in the archived repository anthropics/riv2025-long-horizon-coding-agent-demo.